On November 30, 2026, claude.ai ended one form of model restriction for Enterprise plans: it stopped applying the organization's Claude Code allowlist to sessions in Cowork (the Claude Desktop app's agentic-work tab) and to conversations in the new unified Claude experience. The change left Claude Code outside Cowork subject to the list. Team plans work differently, with claude.ai applying the list to Cowork when it is non-empty. The allowlist in question is `availableModels` in server-managed settings from the admin console.